**A backend job that needs to call Claude**

Rafael maintains a nightly service that sends support tickets to the Claude API for summarizing. He hears that his company's Slack admins set up token-based identity for Claude, and he wonders whether his service can use the same setup to identify itself.

It can't, because his need runs in the opposite direction. Claude Tag's Federated agent access goes one way only: Claude proves who it is to your systems, by presenting a short-lived token signed by Anthropic to your gateway, AWS, Google Cloud, or authorization server.

Rafael's service is a workload that has to prove who it is to the Claude API. The feature for that is Workload Identity Federation on the Claude Developer Platform. He should look there and leave the Slack admins' federated connections for requests that Claude makes to company systems.